**Q: We want Claude on Google Cloud's Agent Platform to use storage we own. Can I point both US and EU at one bucket to keep things simple?**

No, a bucket can serve only one region, so US and EU need separate buckets. With the Claude API beta endpoint Update Google-Managed Project Data Controls, send `storage` with `type: "enabled"` to turn the customer-owned storage control on or change its buckets while it is on. The optional `buckets` map is keyed by region code: an object with `project_number` and `bucket_name` sets that region's bucket, `null` removes it, and an omitted region keeps its bucket.

```json
{
  "storage": {
    "type": "enabled",
    "buckets": {
      "us": { "project_number": "123456789012", "bucket_name": "example-us-bucket" },
      "eu": { "project_number": "123456789012", "bucket_name": "example-eu-bucket" }
    }
  }
}
```

While the control is on, at least one region must have a bucket.